**A Scoring Printout Compared With a Memo Worth Signing**

The trade-study-report skill in Claude for Manufacturing sets a standard for its decision memo: "It should read like something an engineer would put their name on." The failure it contrasts this with is a printout of the scoring table with a sentence bolted on top, which the skill says has not done the job. The two differ in several ways.

| Aspect | Printout with a sentence added | Memo that meets the skill's bar |
|---|---|---|
| Nature | It summarizes the arithmetic. | It states a recommendation and defends it. |
| Support | It offers the scores. | It offers the evidence and the sensitivity finding, which says whether the result is stable or at what weighting it flips. |
| Losing options | The reader must derive the cause from the table. | Each one is named along with the reason it lost. |
| Open risk | It goes unmentioned. | It is stated honestly, including for the winner. |

Two of these rows have consequences in the review. When an option drops out of a memo without explanation, the skill says, the review is invited to re-litigate a question that was already settled.

When risks are missing, the memo overclaims. Because every design carries open risk, the winner included, a recommendation with no risks attached suggests that the analysis found none, which goes beyond what any real trade study can support. The skill therefore makes residual risks mandatory and tells Claude to name items such as a load case that has not been tested, a supplier that is not yet qualified for the material, or a tolerance close to demonstrated capability, even if the recommendation stands regardless.